Single sign-on is one of the two ways a person becomes a member of a Claude Enterprise (claude.ai) organization, and it applies only where the organization has configured it. The other way is accepting an invite, such as one created through the Admin API. Both routes lead to membership of the organization.